A consultant's Zoom integration lists a client's phone trunks using an `:admin` permission. Next she wants it to assign and remove trunks and numbers, and she assumes swapping the verb will do.

For five SIP Connected Audio endpoints, the granular scopes reference in the partner-built Zoom plugin for Claude (`granular-scopes.md`) shows only a `:master` OAuth scope, with no `:admin` alternative:

| Endpoint | Scope |
|---|---|
| Assign SIP trunks | `sip_connected_audio:write:trunks:master` |
| Delete a SIP trunk | `sip_connected_audio:delete:trunks:master` |
| List SIP trunk numbers | `sip_connected_audio:read:numbers:master` |
| Assign numbers | `sip_connected_audio:write:numbers:master` |
| Delete all numbers | `sip_connected_audio:delete:numbers:master` |

Her existing call fits the reference because "List SIP trunks" is different: `sip_connected_audio:read:trunks` comes in both `:admin` and `:master` forms. Listing the numbers, although also a read, is among the `:master`-only five.